**Q: The model that checks my `/goal` condition in Claude Code goes and inspects the repo to verify things, right?**

It doesn't. The evaluator, the model that judges your condition after each turn, neither runs commands nor reads files independently. It works only from what Claude has surfaced in the conversation. So phrase the condition as something Claude's own output can demonstrate. "All tests in `test/auth` pass" is a workable condition because Claude runs the tests, the result lands in the transcript, and the evaluator can read it there. When drafting a condition, ask what Claude would have to show in the conversation to prove it.